A purchasing agent sees a flag on a quote line for a block that seems to fit its specified plate exactly. She asks why a part that fits is being questioned.

The flag comes from the stock step of the path C2 build in the rfq-to-quote skill, from the Claude for Manufacturing plugin. C2 is the path where Claude builds an internal estimating model from the customer's drawing. Stock material, form and size are taken as the drawing or its material spec states them. Claude then runs a fit check: the part envelope plus the cleanup allowance is compared against the stock, and the allowance's source is given alongside it. A part that fits only without cleanup is flagged. Her block matches the plate on its bare envelope but not once the allowance is added, which is exactly the case the flag marks.